**A colleague told me a Managed Agent uses either Anthropic's built-in tools or my own, not both. Is that right?**

No. In Claude Managed Agents, the `tools` array holds both kinds. The built-in toolset is one entry with `type: "agent_toolset_20260401"`, and each of your own tools is a neighboring entry with `type: "custom"`. In TypeScript:

```typescript
const agent = await client.beta.agents.create({
  name: "Code Reviewer",
  model: "claude-opus-5-6",
  tools: [
    {
      type: "agent_toolset_20260401",
      default_config: { enabled: true, permission_policy: { type: "auto" } },
      configs: [
        { name: "web_fetch", enabled: false },
        { name: "web_search", enabled: false },
      ],
    },
    {
      type: "custom",
      name: "run_tests",
      description: "Run the test suite",
      input_schema: {
        type: "object",
        properties: {
          test_path: { type: "string", description: "Path to test file" },
        },
        required: ["test_path"],
      },
      permission_policy: { type: "auto" },
    },
  ],
});
```

Here `default_config` enables the toolset with the `auto` permission policy, under which a call can pause for your approval, and `configs` switches off the two web tools. Turn those on only when the job needs the web.